A `session.status_idled` webhook from Claude Managed Agents fires when the agent is awaiting input or has paused at its session budget. Its JSON payload is an envelope holding the event's ID and time, wrapped around a `data` object that contains the event type and resource IDs:

```json
{
  "type": "event",
  "id": "whe_9d5c1f7e...",
  "created_at": "2026-03-18T14:05:22Z",
  "data": {
    "type": "session.status_idled",
    "id": "session_01XYZ...",
    "session_id": "session_01XYZ...",
    "organization_id": "8a3d2f1e-...",
    "workspace_id": "c7b0e4d9-..."
  }
}
```

The `id` inside `data` is deprecated, so the session should be looked up through `data.session_id`.